**How do I swap in the restored database with Docker Compose?**

*Our self-hosted Claude Managed Agents stack is on Compose, only Postgres is up, and the backup loaded fine into the second database. What makes it the live one?*

One command performs both renames inside the `postgres` container. Run it from the old release's Compose directory:

```bash
docker compose exec -T postgres sh -c 'psql -U "$POSTGRES_USER" -d postgres \
    -c "ALTER DATABASE $POSTGRES_DB RENAME TO ${POSTGRES_DB}_upgraded" \
    -c "ALTER DATABASE ${POSTGRES_DB}_restored RENAME TO $POSTGRES_DB"'
```

The first statement moves your current database aside by adding the `_upgraded` suffix. The second gives its former name to the `_restored` database, which keeps your connection settings valid. Don't substitute values for `$POSTGRES_USER` or `$POSTGRES_DB`, since the container supplies them.